**Hi! Sonnet is our whole stack, and we call it through `bedrock-runtime` on Amazon Bedrock. Can all our Sonnet versions show progress titles while thinking, or is there one I should worry about?**

Four Sonnet models have thinking titles in beta on that endpoint: Claude Sonnet 5.6, Claude Sonnet 5.5, Claude Sonnet 5 and Claude Sonnet 4.6. Titles are the short lines describing what Claude is working on, delivered when you stream a Messages API request with `thinking.display` set to `"titles"`.

The one to watch is Sonnet 4.6. On `bedrock-runtime`, it might respond to the required `thinking-display-titles-2026-12-01` header with a 400 error, as Claude 4.6 and earlier models can. Should you see that, drop the header for Sonnet 4.6 and pick another display value. The three Sonnet 5-series models carry no such caveat.